**I assume I can call the Zoom Contact Center APIs with just a client ID and skip the secret. Right?**

No. The contact-center skill in the Zoom plugin, a partner-built plugin in Anthropic's knowledge-work-plugins repository, marks both `ZOOM_CLIENT_ID` and `ZOOM_CLIENT_SECRET` as required for API/OAuth integrations with Zoom Contact Center. They do different jobs. `ZOOM_CLIENT_ID` is the OAuth app's identity for the Contact Center APIs, and `ZOOM_CLIENT_SECRET` is what the OAuth token exchange uses. You can copy both from the same place: Zoom Marketplace -> OAuth app -> App Credentials. The skill also warns that OAuth secrets should stay out of client-side source control.